**We call the Claude API over plain HTTP from Python, no Anthropic SDK. Can API spans still join our OpenTelemetry traces?**

They can. Copy the current span's trace context into your request headers, because the API reads it from the W3C `traceparent` header. `TraceContextTextMapPropagator().inject(headers)` does the copying. This example sends a user message to a Managed Agents session with the `managed-agents-2026-04-01` beta header:

```python
import os
import httpx2
from opentelemetry.trace.propagation.tracecontext import TraceContextTextMapPropagator

headers = {
    "x-api-key": os.environ["ANTHROPIC_API_KEY"],
    "anthropic-version": "2026-10-21",
    "anthropic-beta": "managed-agents-2026-04-01",
    "content-type": "application/json",
}
TraceContextTextMapPropagator().inject(headers)

httpx2.post(
    f"https://api.anthropic.com/v1/sessions/{os.environ['SESSION_ID']}/events",
    headers=headers,
    json={
        "events": [
            {
                "type": "user.message",
                "content": [{"type": "text", "text": "Summarize the open issues"}],
            },
        ],
    },
)
```

The same injection step applies when you create a session.